When the follow-up request in a Claude API tool loop is rejected, the status code and error type narrow the search, and the message text names the problem. A 400 response of type `invalid_request_error` deserves a look at that text. If the failure came while continuing after a tool call and your code touched Claude's thinking content, expect the message to contain `` `thinking` or `redacted_thinking` blocks in the latest assistant message cannot be modified ``.